**`transport: "policy-only"` in `managedMcpServers`**

`transport: "policy-only"` is a value that a `managedMcpServers` entry can use in third-party (3P) deployments of Claude Desktop. It was introduced in v2.110.0 on 2026-09-15, as part of a set of changes to MCP tool permissions. An entry with this transport sets tool permissions for an MCP server that a plugin provides, without declaring how to launch that server.